**The mod that loads before users' mods**

Before any user-installed mod (a plugin executing code in Claude Code), Claude Code loads a policy mod of its own that users have no way to disable. Anyone can read how it works in the GitHub repository `anthropics/claude-code`, under `mods/sec-default`. Debug log entries refer to it as `cc-plugin-sec-default`, and its name is `sec-default@builtin`, the built-in guard.